What a message thread removes on the Claude API is the repeated upload of the conversation on calls after the first. A benchmark has to include that upload to see any gain. Two rules follow: start the clock before the request is sent, and run the measurement over the uplink that production uses. Skipping either rule leaves the timing blind to the saving.